**The `max` effort level in Claude Code is session-only**

`max` is the top effort level in Claude Code, available on Fable models, Opus 4.6 and later, Sonnet 4.6, Sonnet 5 and later, and Haiku 5.5. When you pick it inside a session, it applies to that session only and is not saved as your default. Keeping it across sessions takes an environment variable:

```bash
CLAUDE_CODE_EFFORT_LEVEL=max
```